Which value goes into `subject_prefix` when you create the Workload Identity Federation rule for an `ant apply` job in GitHub Actions? It has to match the `sub` claim of the job's identity token, here `repo:<owner>/<repo>:environment:agents-prod`. The claim takes that form because the job, which applies Claude API resource files with the `ant` CLI, declares `environment: agents-prod`. Guard that environment with required reviewers and a main-only limit, and grant `contents: write` so the lockfile commit can be pushed.